An integration developer at a retail chain is fixing a parser that crashes on the reply from a call that lists an MCP tunnel's certificates. The parser expects a bare array, and what arrives is an object.

The call is List Tunnel Certificates, a deprecated Admin API beta endpoint at `GET /v1/organizations/tunnels/{tunnel_id}/certificates`. Its response has two top-level fields. `data` is the array he wants, made of `BetaOrganizationTunnelCertificate` objects. `next_page` is either a string or `null`: an opaque cursor for the next page, or `null` when no results remain. His fix is to read certificates from `data` and to let his type for `next_page` accept both forms. Since a tunnel has at most two active certificates, the list is not paginated.

The endpoint will be removed after its migration window, and `/v1/tunnels` on the Claude API supersedes it.